Whether a developer adds a flag when logging in to a self-hosted Claude Managed Agents server depends on what was registered in the identity provider. A provider that needed a different redirect URI calls for a matching `-listen` flag on `cma-server-admin login`, and the remaining flags appear when `-h` is added to that command. The plain form, `./cma-server-admin login https://cma.example.com`, goes with the standard registration, which is `http://127.0.0.1/callback`.